Which people are admins of a particular workspace? A short Python loop over the Claude Admin API answers that by reading the workspace's membership and keeping the entries whose `workspace_role` is `workspace_admin`. Every entry pairs that role with a `user_id`, so the same data shows everyone who has access and at what level. The loop covers all members even with a page size of 10. It iterates over `client.organization.workspaces.members.list`, called with the workspace's `wrkspc_...` ID.

```python
client = anthropic.Anthropic()

for member in client.organization.workspaces.members.list(
    "wrkspc_01JwQvzr7rXLA5AGx3HKfFUJ", limit=10
):
    if member.workspace_role == "workspace_admin":
        print(member.user_id)
```